An app built on the Zoom Meeting SDK that needs to know which participants appear in which order can read that order as a list of user IDs. The Zoom plugin for Claude shows the pattern: skip processing when the pointer is null, loop up to `GetCount()`, and fetch each `unsigned int` ID with `GetItem(i)`. The list is an `IList<unsigned int>*`, and it comes from the video controller's `IMeetingVideoController::GetVideoOrderList()` method.

```cpp
IList<unsigned int>* orderList = videoCtrl->GetVideoOrderList();
if (orderList) {
    for (int i = 0; i < orderList->GetCount(); i++) {
        unsigned int userId = orderList->GetItem(i);
    }
}
```